**What decides whether and when the Rust SDK retries?**

*I thought the HTTP status alone controlled retries in the Anthropic Rust SDK. Is that the full rule? And how long is the pause between tries?*

The status isn't always the deciding factor. When a response carries an `x-should-retry` header, whose value is `true` or `false`, the Anthropic Rust SDK (beta) obeys that header in place of the status code. For example, a 5xx server error is normally retried, but one arriving with `x-should-retry: false` is not.

As for the pause, the SDK waits for the duration given in the `retry-after` header. Otherwise it falls back on a short exponential backoff, meaning a delay that grows from one attempt to the next. By default there are up to two retries, for three attempts in all.